More than about 10 open compliance gaps is the point at which Claude is instructed to offer a dashboard; a user's request triggers the offer at any count. The proposed view has three parts. Gaps are counted by severity, laid out on a timeline by due date, and listed in a sortable grid showing owner, status and last-touched date. The instruction belongs to gap-surfacer, the gap-tracking skill in the regulatory-legal plugin of Anthropic's claude-for-legal GitHub repository.